# Look-Alike Endpoint Pairs in the PagerDuty API

Several PagerDuty endpoints come in pairs with similar paths and different results. The four pairs here appear in the endpoint reference of the `pagerduty-api` skill in Anthropic's `claude-tag-plugins` repository.

**Related versus past incidents.** Both paths hang off a single incident. `GET /incidents/{id}/related_incidents` gives related incidents that are ML-grouped, whereas `GET /incidents/{id}/past_incidents` gives similar incidents that happened earlier.

**Business versus technical dependencies.** Service dependencies are read under `/service_dependencies`, and the next path segment names the kind of service. `GET /service_dependencies/technical_services/{id}` reports the dependencies of a technical service. `GET /service_dependencies/business_services/{id}` does the same for a business service.

**Account log versus incident log.** `GET /log_entries` returns entries from across the account and takes a `since`/`until` window and `team_ids[]`. `GET /incidents/{id}/log_entries` is limited to one incident and shows its paging, acknowledgement and resolution. Both accept `include[]` and `is_overview`, the flag that reduces output to trigger, escalate and resolve entries when true.

**Single versus bulk update.** The presence of an ID in the path decides the body's shape. `PUT /incidents/{id}` requires `From:` and takes a singular `incident` object:

```
{"incident":{"type":"incident_reference","status":"resolved"}}
```

`PUT /incidents` takes a plural `incidents` array, and each element carries its own `id`:

```
{"incidents":[{"id","type":"incident_reference","status",...},...]}
```

In both forms the `type` is `incident_reference`.